At a craft brewery, an assistant built on the Messages API has three chores: compute fermentation averages from batch numbers, run a series of shell commands in which each step relies on the one before, and fix typos in recipe files. The developer planned to design one catch-all tool.

Three existing Messages API tools divide this work. The code execution tool lets Claude run Python and Bash code in a sandboxed container, which suits the averages. The bash tool lets Claude request shell commands, and those commands run in a bash session that keeps its state from one command to the next, which suits the dependent steps. The text editor tool, which Anthropic defines, lets Claude view, create and edit text files, so it handles the recipe corrections.